Claude Code, a platform mostly used by software developers, was named in Anthropic's February 2026 AI Fluency Index report as an area Anthropic wanted to study. An initial analysis done while preparing that study found consistency between Claude Code conversations and Claude.ai conversations. Anthropic called the result preliminary and said Claude Code's very different user base and functionality mean that more substantial research is needed.